**Why file uploads need storage first**

If you have given your self-hosted Claude Managed Agents server nowhere to keep file contents, its file features aren't active. Supplying a bucket changes that, and servers on a single host can use a directory instead. This bucket or directory is called the file store, and providing it is what turns on the Files API, which is in preview for self-hosted servers.